An SDK error can appear before a Claude request is even sent when two mechanisms for retrying refusals on other models are combined. One is the client-side fallback middleware (beta on Claude Platform), and the other is a parameter on the request that duplicates its job. Using a client without the middleware for that request resolves the conflict, and so does dropping the parameter. The parameter in question, which the error message names as unsupported with the middleware, is `fallbacks`.